**I was going to put basic auth in the URL, like `user:password@` in `bootstrapUrl`. Does Claude Desktop accept that?**

It doesn't. Claude Desktop refuses a `bootstrapUrl` that embeds `user:password@`. The supported alternative is the request-headers mode, which authenticates to your bootstrap server (the HTTPS endpoint that returns the configuration) without a per-user sign-in. Alongside `bootstrapUrl`, set either of these keys, or both:

- `bootstrapHeaders` holds a JSON object of headers that the app sends on every bootstrap fetch. A static `Authorization: Basic …` header or an API-key header fits here.
- `bootstrapHeadersHelper` holds the absolute path of an executable that prints such a JSON object on stdout, which suits a short-lived token fetched from your secrets manager.